**Q: We're scripting our Zoom Contact Center setup, and I want to put people into regions and then check who ended up where. Which permissions go with those two calls?**

Each call has its own OAuth scope. According to the granular scopes reference in the Zoom plugin for Claude, a partner-built plugin in Anthropic's knowledge-work-plugins repository, the endpoint Assign users to a region uses `contact_center:write:region_user:admin`. The endpoint List a region's users uses `contact_center:read:list_region_users:admin`.

The resource names differ slightly: assignment is a write on `region_user`, and the listing is a read on `list_region_users`. Both are separate from the scopes for the region itself, such as `contact_center:write:region:admin`, which the reference gives for Create a region.